Switching a PHP application from `$client->messages->create()` to `->createStream()`, or a Java application from `client.messages().create()` to `.createStreaming()`, means the Claude Messages API response now comes as a stream of events. Code that still wants the whole `Message` object needs something to collect those events. The Anthropic SDKs for these two languages give that helper the same name, `MessageAccumulator`.